# Code review: a tool-list change in a Claude API agent that replays thinking

**Context.** This Python agent sends earlier `thinking` blocks back to the Claude API. Each replayed block goes through the preserved-thinking prefix check, which verifies that the conversation before the block is unchanged. A reviewer worried that the pull request below would invalidate thinking in conversations already under way.

```python
def build_tools(existing_tools):
    tools = sorted(existing_tools, key=lambda t: t["name"])
    tools.append({
        "name": "lookup_invoice",
        "description": "Find an invoice by number.",
        "input_schema": {"type": "object",
                         "properties": {"number": {"type": "string"}}},
        "defer_loading": True,
    })
    return tools
```

**Sorting: checked, fine.** The check treats `tools` as a set keyed by tool name. Sorting moves entries around without altering any definition, so replayed thinking stays valid.

**The new tool: checked, fine.** `lookup_invoice` has `defer_loading` set to true, and nothing in the conversation has referenced it yet. Adding a tool under those two conditions does not fail the check.

**Cache markers: checked, fine.** The same pull request moves a `cache_control` marker from an early message to the latest one. These markers may be added, moved or removed anywhere in the request with no effect on the prefix check.

**Serializer swap: checked, fine for the differences found.** The new serializer sorts JSON keys, writes `1.0` where the old one wrote `1`, and sends a message's string content as one text block with the same text. It also trims leading and trailing whitespace from text blocks and drops text blocks that hold only whitespace. Every one of those differences is ignored by the check.

**Verdict.** Approved with respect to preserved thinking. All four changes belong on the review's "checked, fine" line.